A pottery studio's booking site emails class confirmations to whatever address arrives at login. A few customers never get them, and their records show addresses ending in `privaterelay.appleid.com`.

The site uses signing in with Claude, a Beta Service, and reads the `email` claim from the ID token, the signed JWT holding the person's details. That claim, present with the `email` scope, is the address on the person's Claude account, and it can be an Apple relay address. Relay addresses are on `privaterelay.appleid.com` or `private.icloud.com`, and messages that an app sends might not reach them.

The remedy is to ask the person for a contact address. The booking site can check for those two domains after login, prompt the customer for an address to use for confirmations, and send its mail there.